**"no result recorded yet"**

"no result recorded yet" is what a Claude Approvals classifier's line on a pull request says at first. A run can take up to 10 minutes, or longer if the classifier's `def.yml` sets a longer time limit. Under an enforced rule, the end of the run doesn't update the line. The answer shows when Approvals next evaluates the pull request, such as when someone approves it or requests changes. The line then reads, for example, "`repo/change_risk`: reported `low` (advisory)". Claude Approvals is in public beta for Team and Enterprise organizations.